`anthropic.NewToolResultBlock(toolUseID, content, isError)` builds a `tool_result` block in the Anthropic Go SDK and returns it as a `ContentBlockParamUnion`. A `tool_result` reports a tool's output back to Claude. The first argument is the `tool_use_id`, which is the `block.ID` of the tool call being answered. The output comes second and the error flag third.

```go
toolResults = append(toolResults,
    anthropic.NewToolResultBlock(block.ID, result, false))
```